**`quote-build` and unmatched quantities**

The `quote-build` skill in Anthropic's claude-for-manufacturing plugin prices outside processing from awarded breaks, each a quantity with its unit price. When the quote's quantity matches no awarded break, the supplier-bid contract has the skill name the gap, avoid interpolating between breaks, and ask the estimator which break applies. With the awarded breaks from the contract's worked example, any quantity other than 50 or 200 would be such a case:

```yaml
breaks:
  - { quantity: 50, uom: each, unit_price: 3.10, currency: USD }
  - { quantity: 200, uom: each, unit_price: 2.20, currency: USD }
```